`GetYBuffer()`, `GetUBuffer()` and `GetVBuffer()` return the three planes of an I420 (YUV 4:2:0) video frame in the Zoom Meeting SDK. The meeting-bots guide in the partner-built Zoom plugin (anthropics/knowledge-work-plugins) saves a raw frame by writing them in that order: width × height bytes for Y, then (width/2) × (height/2) bytes each for U and V. Its other option, converting to OpenCV for real-time processing, requires copying the planes into a contiguous buffer first.

```cpp
yuvFile.write(data->GetYBuffer(), width * height);
yuvFile.write(data->GetUBuffer(), (width/2) * (height/2));
yuvFile.write(data->GetVBuffer(), (width/2) * (height/2));
```